**Where does this line go? A placement guide for the initiating-coverage balance sheet**

The initiating-coverage skill, in the equity-research plugin of Anthropic's anthropics/financial-services GitHub repository, gives Claude a balance sheet template with five groups of line items. The questions below locate common items within it.

*Is the item cash, a receivable, inventory or a prepayment?* It belongs in current assets, whose rows are Cash & Equivalents, Accounts Receivable, Inventory, Prepaid expenses and Other current assets. The group sums to Total Current Assets.

*Is it property, plant and equipment (PP&E), an intangible or goodwill?* Use non-current assets. Gross PP&E is listed first, then accumulated depreciation, then net PP&E, followed by intangible assets, goodwill and other non-current assets. A non-current total and Total Assets close the asset side.

*Is it debt?* The template has two rows for it. Current debt sits in current liabilities, and Long-term debt sits in non-current liabilities.

*Is it a deferred item?* Deferred revenue is a current liability, listed with Accounts Payable, Accrued expenses, Current debt and Other current liabilities. Deferred taxes is a non-current liability, listed with Long-term debt and Other non-current. Total Liabilities follows the two groups.

*Is it part of equity?* The rows are Common stock, Additional paid-in capital, Retained earnings, Treasury stock and Other equity. Total Equity comes next, and then a Total Liabilities + Equity line.

*Should it be shown as a negative?* Two rows in the template carry parentheses, written (XX): accumulated depreciation among the non-current assets, and treasury stock within equity.